**Rollout order for the unification of Claude Cowork and chat**

Anthropic announced in the Claude changelog that Claude Cowork and chat are now one Claude, meaning that everything Cowork does becomes available from any conversation. The change was announced as a staged rollout, so plans receive it at different times. The order Anthropic gave is as follows.

**First stage: Pro, Max, and Ultra.** These three plans were named as the starting point. Anthropic said the unified experience would reach them on web, desktop, and mobile over the weeks following the announcement.

**Next: Team and Free.** Anthropic said that these two plans follow Pro, Max, and Ultra.

**Enterprise: advance notice.** For Enterprise, Anthropic described a notice period. Enterprise admins will hear from Anthropic at least 30 days before anything changes for their organization.

Reading the sequence by plan gives three different expectations. A Max subscriber belongs to the first group, although a rollout spread over weeks means the change might not have appeared on the day of the announcement. Someone on the Free plan is in the group that comes after Pro, Max, and Ultra. An admin of an Enterprise organization can expect a message from Anthropic ahead of any change, and the 30 days is a minimum, since Anthropic's wording is "at least 30 days."